**Q: Our desk is curious about Anthropic's morning-note skill, but nobody here has patience for long emails. How is the note laid out, and how long does it take to read?**

The template in the morning-note skill (earnings-reviewer plugin, anthropics/financial-services) is meant to be readable in 2 minutes. It opens with a two-line header giving the date, analyst name and sector coverage:

```
**[Date] Morning Note — [Analyst Name]**
**[Sector Coverage]**
```

Four sections follow in order: Top Call, Overnight/Pre-Market Developments, Key Events Today, and Trade Ideas. The last of these is marked "(if any)", so it appears only when there are trade ideas to report.